Ahmed built his runners from the example image and noticed that everything runs as root.

The example runner image does run as root, so he has to add a user. Behind Claude Code's self-hosted Agent Proxy (public beta), a session runs as the runner's user, and that user must be non-root, with no capabilities, no way to gain privileges, no `sudo` rights and no extra groups. It needs a home folder and a `--base-dir` that it can write.

On a Linux VM, Ahmed creates the user and the base folder, then starts the runner with the example runner unit:

```bash
sudo useradd --create-home --user-group --shell /usr/sbin/nologin claude
sudo install -d -o claude -g claude /workspace
```

For runners in Docker, he starts the container with `--cap-drop ALL --security-opt no-new-privileges`.